**How does Claude actually put my signature on a PDF with the PDF Viewer plugin? I'm new to it and want to know what it will ask me for.**

The `view-pdf` skill of the PDF Viewer plugin, in the GitHub repository anthropics/knowledge-work-plugins, gives Claude four steps. First, Claude asks you for the path of your signature or initials image. Second, it opens the document with `display_pdf` and checks the returned `formFields` for signature-type fields, or asks you which page and position to use. Third, it calls `interact` with the `add_annotations` action, using `type: "image"` at the target coordinates. Last, it runs `get_screenshot` to confirm that the image landed in the right place. What you get is a visual signature image, not a certified or cryptographic digital signature.